**Q: I assumed /my-account in the SearchAtlas Toolkit only shows my quota. Is that all it does?**

It shows more than that. A quota summary is included, but `/my-account` in the SearchAtlas Toolkit plugin is an overview of the user's whole SearchAtlas account. It lists all OTTO projects, brand vaults, Google Business Profile (GBP) locations, PPC (pay-per-click) campaigns, content artifacts and AI visibility projects across that account. The plugin, which is listed on the Claude marketplace, keeps the detailed look at one business in a separate command, `/business-report`.